A developer at a fundraising firm keeps a donor database and a Zoom calling list in step. Her job must read who is on the list, add one new person, and correct several existing entries together.

In the Zoom Auto Dialer API, the entries in a call list are called prospects, and one path handles all three tasks. The Auto Dialer reference of the Zoom plugin for Claude (anthropics/knowledge-work-plugins) shows:

```
GET   /dialer/call-lists/{callListId}/prospects
POST  /dialer/call-lists/{callListId}/prospects
PATCH /dialer/call-lists/{callListId}/prospects
```

GET lists all prospects in the call list (operation ID `ListAllProspectsInCallList`). POST creates one prospect (`CreateProspect`). PATCH updates prospects in batch (`UpdateProspects`). She notes the difference in number: POST on this path adds a single prospect, while PATCH on the same path is the batch update. `{callListId}` is the ID of the call list.